**Returning a long list in pieces from an MCP server**

A server built on the Model Context Protocol (MCP) may have a very long list of resources, prompts or tools to report. It does not have to send everything at once. The server can yield a smaller chunk, and the client can ask for more afterward. MCP calls this pagination, and specification version 2026-07-28 supports it for list operations that may produce large result sets.